**Q: I already got image uploads working with the Claude API last week, which took me a while. Please tell me PDFs aren't a whole new thing to learn?**

They aren't. Sending a PDF to Claude through the Claude API works similarly to sending an image, and the code is nearly identical. The functional differences are the two file type specifications: the content block's `"type"` becomes `"document"` instead of `"image"`, and the `"media_type"` becomes `"application/pdf"` instead of something like `"image/png"`. In Python, the PDF block looks like this, where `file_bytes` is the base64-encoded file as a string:

```python
{
    "type": "document",
    "source": {
        "type": "base64",
        "media_type": "application/pdf",
        "data": file_bytes,
    },
}
```

Point your file-reading code at the `.pdf` file and the rest of your approach carries over.